The two credentials that a Salesforce admin hands over go into Claude fields with different names. The consumer key of the External Client App belongs in OAuth client ID, and the consumer secret belongs in OAuth client secret. To reach these fields, a Claude Primary Owner or Owner opens Organization settings > Connectors and picks "Salesforce (Beta)". Saving there configures the Salesforce MCP connector used by the Salesforce in Claude plugin, which is in beta.